# The Structure of a GTK Client for the Zoom Video SDK

Zoom's native SDKs are written in C++. The SDK Wrappers and GUI Integration guide, part of the partner-built Zoom plugin in `anthropics/knowledge-work-plugins`, describes a Linux GTK design with two layers. The upper layer is a C++ application written with GTKmm, the C++ wrapper for GTK. The lower layer is the native Zoom SDK, `libvideosdk.so`, which the application reaches through direct C++ calls.

Three technologies share the work inside the application layer. GTK widgets such as `Gtk::Window` and `Gtk::Box` form the interface, Glib signals handle events, and SDL2 renders video.

The sample project, `videosdk-linux-gtk-quickstart`, produces a binary named `SkeletonDemo` and assigns each job to its own files:

| File | Responsibility |
|---|---|
| `zoom_v-sdk_linux_bot.cpp` | Main entry and GTK UI |
| `VideoRenderer.h/cpp` | SDL2 video rendering |
| `VideoDisplayBridge.h/cpp` | Bridge from the SDK to the renderer |
| `PreviewVideoHandler.h/cpp` | Self video |
| `RemoteVideoRawDataHandler.h/cpp` | Remote video |

The first of these files holds `MainWindow`, a class derived from `Gtk::Window`. Its constructor creates every widget with `Gtk::make_managed`. Three `Gtk::ComboBoxText` selectors handle device selection for the camera, microphone and speaker. Two buttons are labeled "Join Session" and "Leave Session". Two `Gtk::DrawingArea` widgets hold self video and remote video, with SDL embedded in them.

```cpp
m_cameraCombo = Gtk::make_managed<Gtk::ComboBoxText>();
m_micCombo = Gtk::make_managed<Gtk::ComboBoxText>();
m_speakerCombo = Gtk::make_managed<Gtk::ComboBoxText>();

m_joinButton = Gtk::make_managed<Gtk::Button>("Join Session");
m_leaveButton = Gtk::make_managed<Gtk::Button>("Leave Session");

m_selfVideoArea = Gtk::make_managed<Gtk::DrawingArea>();
m_remoteVideoArea = Gtk::make_managed<Gtk::DrawingArea>();
```